Finding out where a Claude Tag workspace's setting came from, or which Slack workspace a record refers to, means reading attributes on the workspace object. The settings level behind each value is in `sources`, and Slack's identifier is in `slack`. Alongside them sit `settings`, `id`, `created_at` and `updated_at`. All six are read-only and appear on every item that `anthropic_beta_claude_tag_slack_workspaces` returns, a data source of the public beta Anthropic Terraform provider.